`disabled` is one of the DM (direct message) policies in the iMessage channel plugin for Claude Code, alongside `allowlist` and `pairing`. Under `disabled`, the plugin drops everything except self-chat. Self-chat means texting yourself from a device signed into your Apple ID, and those messages continue to reach the assistant while all other senders are dropped.